A logistics engineer has set up an agent that condenses shipping incident reports. He wants to try it from a terminal before writing any application code around it.

With Claude Managed Agents, once an agent and an environment both exist, the `ant` CLI can start a session, which is the run that messages are later sent to. The `ant beta:sessions create` command takes the agent ID and the environment ID, and this example also sets a title:

```bash
ant beta:sessions create \
  --agent agent_011CYm1BLqPXpQRk5khsSXrs \
  --environment-id env_01595EKxaaTTGwwY3kyXdtbs \
  --title "Summarization task"
```

The JSON output includes the new session's `id`, for example `"session_01JZCh78XvmxJjiXVy3oSi7K"`, and its `status`, for example `"running"`. He should copy the `id`, because the commands that send messages and list events take it as `--session-id`.